**Getting an agent ID when Amazon Bedrock refuses agent operations**

If Amazon Bedrock will not let you create or list Claude Managed Agents agents (a beta API), the way you signed in may be the reason. The agent you need for a session, one with an `execution_identity` that supplies its IAM role, has to be created by a caller signed in as an IAM role, who then gives you the ID. Amazon Bedrock can refuse all agent operations for anyone signed in through an identity provider, the caller type named `person_actor`.